**Questions and answers about adding Grain to Claude**

*Where is Grain found?* Grain appears in the Claude marketplace on claude.com, where its listing carries the tagline "Put your meetings to work" and an option to add it to Claude.

*Which meeting platforms does it cover?* By the listing's account, Grain captures and transcribes meetings where they take place. Meet, Zoom, Teams and Slack are named, followed by "and more".

*Does it suit someone who works with clients?* Three of the five example prompts point that way. One has Claude draft a proposal for the sample client AcmeCo from the context of every call held with that client. Another creates a project holding every AcmeCo meeting, as preparation for a QBR (quarterly business review). A third finds and clips recent moments in which customers pushed back on pricing, so that the clips can be shared with sales.

*What about research and internal meetings?* The remaining two prompts address these. One asks which pain points came up most often across the month's user interviews. The other requests a summary of the team meetings missed during the week, with a flag on anything the user should weigh in on.

*Are there tools whose names do not refer to meetings?* Yes. Among Grain's tools for Claude are two suggestion tools, `suggest_calendar_event` and `suggest_email_draft`, as well as `myself` and `list_workspace_users`.